**Q: How does the Claude API decide that a request is "from a browser"? Do my server-side calls need the direct browser access header too?**

It goes by the `Origin` header. Browsers add `Origin` to their requests, while server-side HTTP clients normally leave it out.

Two browser rules depend on it. One requires `anthropic-dangerous-direct-browser-access: true` on direct browser requests. The other is the block that some organization and workspace settings, such as Legacy zero data retention (Legacy ZDR) and HIPAA readiness, place on browser requests. Both apply only when a request includes `Origin`.

An ordinary server call without `Origin` therefore needs no special header and isn't subject to the block. A server request that does carry `Origin`, such as a browser request forwarded unchanged, is handled as browser traffic.